**Q: Do I still have to pin a commit SHA for our private plugin marketplace to auto-install in Claude Desktop? Bumping it for every release is tedious.**

Not for that kind of entry. Claude Desktop v18.57950.1 (2026-12-08) changed `allowedPluginMarketplaces` in third-party (3P) deployments. A marketplace in a private repository that has a credential and installs automatically no longer needs a commit SHA, and it follows the newest version.

All three conditions apply: a private repository, a credential, and automatic installation. Check your existing list as well. Such entries that you had already marked automatic started to install after the update.